An app that accepts both PNG screenshots and PDF reports can upload either kind to the Claude Files API and point to it the same way in a Messages API request. A PDF travels in a `"document"` content block and a PNG in an `"image"` content block, each wrapping a file source built from the upload's `id`.

```python
uploaded = client.files.upload(
    file=("report.pdf", open("report.pdf", "rb"), "application/pdf"),
)
block = {"type": "document", "source": {"type": "file", "file_id": uploaded.id}}
```

This Python code needs SDK 0.124.0 or later and sends no beta header. The Files API does not run on Amazon Bedrock or Google Vertex AI.